An antiques marketplace has a backlog of listings for Claude to describe, and its developer has two worries: the price of the job, and one workspace's experiments crowding out the live shopping assistant. The current workaround is a hand-kept note of the limits and a polite request to colleagues.

Claude Platform has a feature for each worry. Batch processing gives a 50 percent discount on batch requests, so sending the backlog that way halves its price. The Rate Limits API reads the organization's configured rate limits, replacing the note, and sets workspace rate limits, replacing the request.

To confirm afterward how much traffic ran as batch, a Claude Console organization can filter the legacy Usage and Cost API's `/v1/organizations/usage_report/messages` endpoint with `service_tiers[]=batch`, using Admin API credentials. New reporting integrations should use the Usage and Cost Analytics API (beta).